**Decision guide: which Anthropic Python SDK call fits the job**

**You want the input token count before sending anything for a reply.** Use `client.messages.count_tokens(model="claude-opus-5-6", messages=[{"role": "user", "content": "Hello, world"}])`. The number is on the returned object's `input_tokens` attribute.

**You want to know exactly what a finished request used.** No extra call is needed. The object returned by `client.messages.create(...)` has a `usage` property that prints like `Usage(input_tokens=25, output_tokens=13)`.

**You have several requests to submit together.** Batch processing sits under `client.messages.batches`. Pass `create()` an array named `requests`, in which every item pairs a `custom_id` identifier with `params`. The `params` object holds the same parameters as a standard Messages API request:

```python
from anthropic import Anthropic

client = Anthropic()

client.messages.batches.create(
    requests=[
        {
            "custom_id": "my-first-request",
            "params": {
                "model": "claude-opus-5-6",
                "max_tokens": 1024,
                "messages": [{"role": "user", "content": "Hello, world"}],
            },
        },
    ]
)
```

**You want Claude's tool calls handled automatically.** Use the tool runner in the `beta` namespace. Decorate your Python functions with `@beta_tool`, build a runner with `client.beta.messages.tool_runner(max_tokens=1024, model="claude-opus-5-6", tools=[...], messages=[...])` with those functions in `tools`, and iterate with `for message in runner:`.

**You need to upload a file.** Call `client.files.upload(file=...)` and choose the argument by what you already hold. A path on disk goes in as a `PathLike` object such as `pathlib.Path`, bytes in memory go in as a `(filename, content, content_type)` tuple, and an open binary file goes in as a `BinaryIO` file-like object.